**How Claude Tag gets into a Slack channel**

There are three ways for Claude Tag, Claude working in Slack, to enter a channel: the channel is a public one chosen on the Launch step of setup (when that step lists any), a member adds it to that channel, or an admin's auto-join channel-name rule applies. Without such a rule it doesn't join by itself. Once launched, it can be tagged wherever it has joined, because pairing spans the entire workspace. Teams running a pilot can restrict it to chosen channels.